**How do I give one of our service accounts access to a workspace through the API?**

Use the Add Workspace To Service Account method, which is part of the Claude API's beta organization endpoints. Send a POST request with the service account's ID in the path:

```
POST /v1/organizations/service_accounts/{service_account_id}/workspaces
```

`service_account_id` identifies the service account you want to add. The JSON body names the target in `workspace_id` and the role to grant in `workspace_role`, and the service account joins that workspace with that role. Authenticate with an OAuth access token that carries the `org:admin` scope, because Admin API keys aren't accepted here. An archived workspace returns HTTP 400, and an archived service account is rejected.